A restaurant's ordering kiosk runs its waiter agent on Claude Managed Agents. At 7 p.m. the kitchen sells out of salmon. The developer's current fix is to abandon the diner's session and open a new one with a rewritten prompt.

That workaround exists because the `system` field on the agent definition, which holds the top-level system prompt, is fixed for as long as a session lives. Mid-session changes go through a `system.message` event instead, sent to `POST /v1/sessions/{id}/events`. It suits revised constraints like the salmon, a different persona, or context fetched at runtime, and it shapes the accompanying turn and all later ones.

The agent's primary model must support it: Claude Fable or Claude Mythos 5, 5.1 or 5.2, Claude Opus 4.8 and later, Claude Sonnet 5.5 and later, or Claude Haiku 5.5. Claude Sonnet 5 does not qualify.